**How your own Claude Tag channel runs**

Your own Slack channel with Claude Tag, meaning a channel with only you and Claude in it, runs on a different account from a one-to-one DM. It uses the connections an admin set for that channel, and its usage bills to the organization. What Claude learns there accumulates as channel memory, which later threads in the channel build on. Routines, Claude Tag's scheduled work, can also post to the channel on a schedule.